Legacy modernization, threat protection, faster research and audits are the four uses Anthropic lists for agents built on Amazon Bedrock. The first covers rewriting a codebase in a new language, refactoring logic or replacing outdated APIs. The second covers incident management, vulnerability patching and writing detection rules. Research agents run experiments, analyze results and keep iterating until the target is reached, while audit agents collect evidence, test controls and report needed fixes. These are offered as ways to use Claude Managed Agents for Amazon Bedrock, and Anthropic calls Claude Managed Agents ideal for complex, long-running work across many systems.